The owner of a small home care agency has just lost his second-in-command and dreads taking every late-night call himself. He asks a peer whether anyone has got through such a gap.

Anthropic's case study on Zingage, the Claude-powered AI agent platform for home care, tells of an owner who had recently lost her Director of Operations. She came into the office one morning and found a new overnight shift on the schedule that nobody on her team had added. A client had called after hours needing help, a call that previously would have gone to voicemail. Zingage answered, found a qualified caregiver, confirmed availability and wrote the shift directly into the electronic medical record (EMR). The result was twelve new billable hours on the schedule, and the owner wasn't woken up.